**Why a large workflow does not fill Claude's context**

A Claude Code dynamic workflow can produce many intermediate results, such as per-claim verdicts and quoted lines from source documents, without loading them into the launching session's context. The JavaScript orchestration script stores that material in its own variables as subagents finish. The session receives one thing: the value the script passes back with `return {...}`, for example a compiled fact-check report.